# Design note: controlling where Claude Code's WebSocket watches connect

A WebSocket watch is a Monitor tool connection through which Claude receives a server's events in the background. Administrators have several controls over it, and one gap to account for.

**Built-in address check.** Claude Code rejects a URL aimed at a private, link-local, or cloud-metadata address. The check includes hostnames that the user's machine resolves to such an address.

**The proxy gap.** The address a proxy finds is not checked by Claude Code. Behind a proxy, a watch can therefore reach those internal addresses unless the proxy itself blocks them. Proxied machines may also see watches fail with `could not resolve <host>`. The remedy is to restart Claude Code v2.1.319 or later with `CLAUDE_CODE_PROXY_RESOLVES_HOSTS` set to `1`, which makes the proxy perform the lookup.

**Host lists.** Entries in `sandbox.network.deniedDomains` are refused. For a tighter policy, `allowManagedDomainsOnly` in managed settings refuses any host that isn't on the managed allowlist.

**Approval.** With no `Monitor` allow rule, the user is prompted before Claude opens the socket, and the prompt has no option to stop asking for that host. Auto mode passes the decision to its classifier unless an ask rule applies.

**Blanket Bash ask rules.** From v2.1.319, an ask rule written `Bash` or `Bash(*)` puts these watches behind an approval that allow rules, `PreToolUse` hooks, `bypassPermissions` mode, and the classifier can't supply. A `PermissionRequest` hook is able to approve it. When no one is there to answer, as in `dontAsk` mode, Claude Code denies the watch.